At a retailer rolling out a coding agent to several departments, the identity manager wants sign-in tied to company accounts, while the finance partner wants a ceiling on what each group can spend.

Access to Claude Code can be controlled with SSO (single sign-on). The Enterprise plan adds four more access controls: role-based permissions, SCIM provisioning, tenant restrictions for personal accounts and IP allowlisting.

The finance partner's request is also met on Enterprise. Administrators there can set spend limits at three levels: the organization, groups or individuals. They can also choose which models people can use and cap effort levels by role. These spend and model controls are described by Anthropic as Enterprise features.